**Case study in experimental control: the 120-character search limit**

When a tool restricts one model more often than another, the restriction might explain a score gap. Anthropic met this question while running Claude models as research agents on DeepResearch Bench II through the Messages API.

The agent had no shell. It worked with search and fetch tools hosted by the evaluation harness over an Anthropic web index holding nothing dated after March 17, 2026, made 12 to 33 searches per task, and received an error on about a quarter of its fetches. The search tool shortened any query over 120 characters at the last whole word and told the agent that it had done so.

Exposure was uneven. The cut touched 57% to 59% of searches from Claude Fable 5.2 (tested before release), 49% from Claude Sonnet 5.5, and 26% to 31% in the Claude Opus 5.5 and Claude Fable 5.1 settings. On November 3, 2026, Fable 5.2 at `high` effort finished 1.9 points behind Opus 5.5 at `medium` over 44 tasks.

Two observations bear on whether the cut caused that deficit. First, within a single task, Fable 5.2's runs with more shortened searches scored no lower. Second, Anthropic reran both models on November 6 and 7, 2026, three runs per model in each of two sets, one cutting long queries and one refusing them. Across the 43 tasks scored in both sets, Fable 5.2 at `high` trailed by 0.9 points with the cut (95% interval 1.0 above to 2.7 below, which contains the earlier 1.9) and by 1.9 points with refusal (0.0 to 3.7). The gap grew by 1.0 point (0.8 smaller to 2.8 larger), which was not a measurable change.